Priya, a technical writer, has agreed on a plugin plan with two skills and one agent. She wants to prepare her answers before the design conversation with Claude.

Phase 3 of the create-cowork-plugin skill, in Anthropic's knowledge-work-plugins repository, lists what Claude asks in order to specify each component before implementation. For a skill, it asks which user queries should trigger it, which knowledge domains it covers, and whether it should include reference files for detailed content. If the skill is a user-initiated action, Claude also asks which arguments it accepts and which tools it needs, such as Read, Write, Bash or Grep. For an agent, which handles autonomous multi-step tasks, Claude asks whether it should trigger proactively or only when requested, which tools it needs, and what its output format should be.